**A coding agent runs tool after tool without a word**

A Claude API coding agent reads files, runs a search and edits code, while the person watching sees only the calls. Searching the text blocks for commentary turns up nothing. On models that write notes between tool calls, the notes travel in thinking blocks, and by default those come back with no content. The feature to show in the application is called progress updates.